Yesterday a volunteer who maintains a marathon's registration software signed in from his terminal with Anthropic's command-line tool. Today he is writing the Java part, an AI agent that sorts runners' questions, and he wonders whether he must also generate a key and export it as a variable.

He can skip that step. In the Anthropic Java SDK, `AnthropicOkHttpClient.fromEnv()` accepts three sources of credentials, and the profile left by `ant auth login` (`ant` being the Anthropic CLI) is one of them. The other two are the environment variables `ANTHROPIC_API_KEY` and `ANTHROPIC_AUTH_TOKEN`.

```java
import com.anthropic.client.okhttp.AnthropicOkHttpClient;

// Works with an `ant auth login` profile
var client = AnthropicOkHttpClient.fromEnv();
```

The same two lines serve a teammate who sets either variable instead, and both can go on to call Claude Managed Agents through `client.beta()`.